# Worked Example: Tracking a Subagent with TypeScript Agent SDK Hooks

An application built on the TypeScript Agent SDK needs a one-line report for each subagent: when it started, where its transcript is, and which background tasks and crons were listed when it stopped. Two hooks, callbacks that the SDK runs at named events, supply the data.

The `SubagentStart` input provides the key. `BaseHookInput` leaves `agent_id` and `agent_type` optional, but `SubagentStartHookInput` requires both as strings, so `agent_id` can index a map without a check.

The `SubagentStop` input provides the rest. It has everything `StopHookInput` has, namely the boolean `stop_hook_active` and the optional `last_assistant_message`, `background_tasks` and `session_crons`. On top of that it has `agent_id`, `agent_type` and `agent_transcript_path`.

```typescript
const startedAt = new Map<string, number>();

function onStart(input: SubagentStartHookInput): void {
  startedAt.set(input.agent_id, Date.now());
}

function onStop(input: SubagentStopHookInput): string {
  const tasks = (input.background_tasks ?? []).map((t) => `${t.id}:${t.status}`);
  const crons = (input.session_crons ?? []).map(
    (c) => `${c.schedule} recurring=${c.recurring}`
  );
  return [
    input.agent_type,
    startedAt.get(input.agent_id),
    input.agent_transcript_path,
    ...tasks,
    ...crons,
  ].join(" | ");
}
```

The `?? []` fallbacks are there because either array can be missing. Inside `background_tasks`, each `BackgroundTaskSummary` always has `id`, `type`, `status` and `description`. Its `command`, `agent_type`, `server`, `tool` and `name` fields are optional, so a richer report has to test for them. Inside `session_crons`, each `SessionCronSummary` has four required fields: `id`, `schedule`, `prompt` and the boolean `recurring`. A `Stop` hook receives the same two summary types, so the mapping code works there unchanged.